To learn why a request in a Message Batch diverged from an earlier request in the prompt cache, a developer can ask the Claude API for an explanation. The earlier request is identified with `previous_message_id`, and the answer comes back in the response as `diagnostics.cache_miss_reason`. On the beta `POST /v1/messages/batches` endpoint, `previous_message_id` is supplied through the optional `diagnostics` parameter in the request's `params`.